A bookkeeping startup runs its invoice-reconciliation agent on its own Kubernetes cluster. Partway through a session, the agent tries to install a spreadsheet library, and the attempt goes nowhere. The team deployed Claude Managed Agents (beta) with `cma-sandboxes`, the Helm chart from Anthropic that gives each session its own pod.

The failure comes from how the chart is built. Anthropic's published sandbox image is Alpine Linux, and it ships with `bash`, `curl`, `jq`, and the `ant` CLI. The chart starts that image as a non-root user on a read-only root filesystem. As a result, an agent has no way to install packages while a session is running.

The team should list what the agent's commands need beyond those four tools and put it into an image ahead of time. That means building their own images from the repository at the release's tag and pointing `image.registry` at their registry.